**Clock and sentence on 70 physics problems: single agent and team**

The elapsed-time clock (a marker such as `[elapsed 252s]` added before each request) and a "time matters" sentence were tested with Claude Opus 5.5 on Anthropic's internal set of 70 research-level physics problems. The set is adapted from CritPt, and its scores aren't comparable to published results. A single agent's typical problem took 7% less time and cost 4% less, with a score 3.0 points lower out of 100 (95% interval 0.4 to 5.6 lower). For the agent team, typical time shifted 3% or less and score showed no clear change.